Hana had set her marketplace CI to fail on unpinned launchers, yet one entry passed with a `pin-state not assessed` warning. The plugin's `.mcp.json` turned out to be a symlink.

The static pin check in the scan-plugins action from anthropics/claude-plugins-community checks each entry out with symlinks as plain files and no LFS smudge, so it reads only file content of the pinned commit. When an entry's `.mcp.json`, `plugin.json` or `.claude-plugin` folder is committed as a symlink, or a manifest is stored through git LFS, the check does not follow or fetch it. The entry gets the `pin-state not assessed` warning and `assessed: false` in the `pin-scanned` output. The job does not fail on this, even with `fail-on-unpinned-autoexec: true`. To block such entries, Hana has to gate on `assessed` herself.